**Glossary for webhook-driven self-hosted workers in Claude Managed Agents**

These terms apply to Claude Managed Agents, in beta on the Claude API and Claude Platform on AWS under the header `managed-agents-2026-04-01`. Webhook triggering is available with the Python, TypeScript and Go SDK workers. The `ant` CLI worker doesn't offer it.

**`session.status_run_started`.** The event that wakes a webhook-triggered worker. You subscribe to it by defining an endpoint in the webhook settings of the Claude Console, and Anthropic must be able to reach that endpoint.

**Webhook signing key.** A value beginning with `whsec_`, exported on the handler host as `ANTHROPIC_WEBHOOK_SIGNING_KEY`. The handler checks incoming payloads with it. It is not the credential that the worker presents when it polls.

**Environment key.** The worker's own credential, read from `ANTHROPIC_ENVIRONMENT_KEY`. In Python it goes to the client as `anthropic.AsyncAnthropic(auth_token=environment_key)`.

**Work item.** An entry that the worker claims from the environment's queue. In Python, `work.id` identifies the item and `work.data.id` identifies its session.

**`handle_item()`.** The SDK method that processes one claimed work item, spelled `handleItem()` in TypeScript and `HandleItem()` in Go. It fetches skills, executes tool calls, sends the results back and returns, so handler code implements none of those steps.

**Work secret.** A per-session value on the claimed item, `work.secret` in Python, that lets the worker mount the session's memory stores. A handler that claims items itself supplies it as `work_secret` (TypeScript `workSecret`, Go `WorkSecret`). A worker that polls through `run()` (Go `Run()`) has it already.